On the Claude Console's OAuth apps page, platform.claude.com/customers/oauth-apps, clicking **Create** starts a product's registration with Anthropic for Linked billing (beta). The resulting app binds two values together: a client ID and a redirect URI. The redirect URI is the address in the product where the browser arrives once a customer has approved, and it has to comply with the redirect URI rules.